`slack_workspace`, a settings level in the Anthropic Terraform provider's `anthropic_beta_claude_tag_slack_workspaces` data source, marks the workspace as the origin of a setting's value. It has one read-only string field, `slack_workspace_id`, under `items.sources.environment_id`, `items.sources.guest_policy` and `items.sources.instructions`. The field holds the workspace's identifier starting with `slws_`. It is not Slack's own identifier for the workspace, which starts with `T`.

```
items.sources.environment_id.slack_workspace.slack_workspace_id
items.sources.guest_policy.slack_workspace.slack_workspace_id
items.sources.instructions.slack_workspace.slack_workspace_id
```